A founder building an assistant for architects keeps looking at daily usage counts and suspects they miss something. People try the tool once, but she can't tell whether anyone depends on it. She looks for how another company judges real reliance.

Runway, which built Runway Agent on Claude to turn creative briefs into finished media, cares most about one number: how much of their work people trust the agent with over time. New users typically test Runway Agent on a single shot or a quick idea. Runway treats it as the sign of real reliance when those same people come back with bigger, more important projects, such as full ads, multi-shot films and campaign variations. The signal is therefore the growth in size and importance of what a person hands over, from a first small trial to work that matters to them.